**Finance is asking what our scheduled Claude cache warm-up calls cost. What shows up on the bill, and how do I verify they did anything?**

A pre-warm request, a Messages API call with `max_tokens: 0` that fills the prompt cache, is charged like any other request: if the prefix is not already cached, it incurs a cache write charge. Zero output tokens are billed.

To confirm a write happened, read `usage.cache_creation_input_tokens` in the response. An excerpt from a successful write:

```json
"usage": {
  "input_tokens": 8,
  "cache_creation_input_tokens": 5120,
  "cache_read_input_tokens": 0,
  "output_tokens": 0
}
```

Here 5,120 tokens were written to the cache and nothing was generated.